**Decision guide: choosing a route for Claude CMEK with AWS KMS**

Setting up a customer-managed encryption key (CMEK) for Claude means making a key in AWS KMS, opening it to Anthropic through its key policy, and using it in Claude Platform or Claude Enterprise. Several choices shape how that goes.

**Which procedure applies?** Look at the Claude Console sidebar. **Account managed by AWS** there means the organization uses the CMEK setup for Claude Platform on AWS, which is a separate procedure. Otherwise the standard AWS KMS setup fits.

**By hand or with help?** Claude Code can set the feature up from this prompt:

```text
/claude-api help me configure a customer-managed encryption key with AWS KMS
```

**New key or existing key?** A new key can be made in the AWS console or the AWS CLI. A key already in AWS KMS is usable once its key policy is replaced. If that key is already protecting Claude data, the replacement policy needs one additional statement.

**Should the key be limited to certain workspaces?** The key can be restricted to particular workspaces by listing their compartment IDs.

**Which workspace on Claude Platform?** It must be one that retains data. Prefer a fresh workspace, because anything stored earlier stays encrypted under Anthropic's key.

**What about Claude Enterprise?** CMEK switches off or alters some features there, so find out which ones before beginning.